**Trying all 17 advisors against one fixed executor**

A developer comparing advisor models might want to hold the executor (the request's top-level model) constant and cycle through every candidate. In the Claude API's beta advisor tool, 17 models can advise, and only two executors take the full set, because they alone admit the Claude Sonnet 4.6 advisor. Claude Haiku 4.5 stays out of the candidate loop, as no executor accepts it as advisor. Data retention requirements still apply to advisors such as Claude Opus 5.6. The executors suited to this comparison are `claude-haiku-4-5` and `claude-sonnet-4-6`.